Wrapping a native C++ SDK for a C# application raises several recurring problems: letting native code call back into managed code, making sure native resources get released, converting strings, and moving binary data across the boundary. C++/CLI answers to these four problems appear as Patterns 3, 4, 5 and 6 (`gcroot<T^>` callbacks, destructor plus finalizer for IDisposable, string conversion, and array/buffer conversion) in the UI Integration Guide for Zoom Video SDK Windows. That guide belongs to the partner-built Zoom plugin in anthropics/knowledge-work-plugins on GitHub.